**Trusted Devices and the Claude Code terminal machine**

Trusted Devices requires verified devices for viewing or steering Remote Control sessions from claude.ai, the Claude mobile apps, or Claude Desktop. The machine that runs Claude Code in the terminal has a credential of its own under this setting. It receives that credential automatically when the developer signs in to the Claude Code CLI.